**How information moves while a script is open**

Claude Managed Agents, in beta with the header `managed-agents-2026-04-01`, offers async tools, under which an agent's scripts and tool calls can remain open while the session is managed. The arrangement needs a session and a client that answers its tool calls. A typical case is a deploy that has run for 10 minutes when the user asks how far it got and then cancels it.

*From the user to the agent.* The client sends a `user.message` without waiting for idle. The API accepts it at `requires_action` as well, though a few cases of rejection remain. The agent may read it and answer before its scripts finish, or read it later, and the answer might wait for a script's output.

*From the agent to the user.* Replies arrive as `agent.message` events, with a gap. When the agent writes text in the same response that starts a script or a wait, that text might have no such event, even if it answers the user. A message that asks for a report makes one more likely.

*From a tool to the agent.* A custom tool call has a single result, which leaves no room for interim progress. The client passes updates along as messages. These are read by the primary thread, including when the call came from a subagent.

*From a system message to the agent.* A `system.message` sent together with a call's result can take effect before the agent reads the script's output. A client shouldn't count on the agent having seen that output first.